Claude's official interface shows all three MCP (Model Context Protocol) primitives in action. Prompts, the user-controlled workflows, appear as the workflow buttons. Resources, the app-controlled data, are visible in the Google Drive integration. Tools, the model-controlled functions, operate behind the scenes when Claude executes code or performs calculations.